Lena, a data engineer, has written several sets of task instructions for Claude Code: one for reviewing code, one for writing documentation, one for debugging her pipeline framework. She wonders how Claude is supposed to know which set belongs to the request she just typed.

These instruction sets are Claude Code skills, and the choice is made through each skill's description, the field next to the name in the frontmatter of its `SKILL.md` file. Claude reads the request, compares it with all the available skill descriptions, and activates the skills that match. When Lena asks Claude to review a pull request, the skill whose description covers PR review is the one Claude finds. So she writes each description to say what the skill does and when to use it, because that text is how Claude decides whether to use the skill.